**Q: Requirements for Claude-made widgets on iOS? And which model should I pick?**

You need an iPhone on iOS 26.4 or later, or an iPad on iPadOS 26.4 or later, plus the latest version of the Claude app. Custom widgets are in beta and come with the Pro, Max, and Ultra plans. The extra large size has a stricter requirement: it needs an iPad, or an iPhone running iOS 27. If you have an older widget and want that size, ask Claude to add the iPad size to it. For the model, choose the newest Opus or the newest Sonnet, since those make the best widgets.